**Q: How is the Enterprise Search digest supposed to work out who people are, or which project a message refers to?**

Through your memory system, if you have one. The digest skill of Anthropic's Enterprise Search plugin, found in the GitHub repository anthropics/knowledge-work-plugins, tells Claude that when the user has a memory system (CLAUDE.md), it should use it to decode people's names and project references while building the digest. The digest draws on activity from connected tools such as chat and email, attributes action items to people and groups entries by topic or project, so names and project references appear throughout it. The instruction is conditional: it applies when a CLAUDE.md memory system exists for that user.